An IT lead at an architecture studio, Senthil Nair, built a lookup that figures out whether each colleague ran out of daily, weekly or monthly allowance before approving their request for more. The lookup is unnecessary when the goal is to raise the limit that stopped them. The Claude API's Approve Spend Limit Increase Request endpoint (`POST /v1/organizations/spend_limit_increase_requests/{spend_limit_increase_request_id}/approve`) takes an optional `period` body parameter that defaults to the period the member was blocked on.

Sending only `{"amount": "50000"}` writes the new per-user limit for that blocking period. To choose the window explicitly, Senthil passes `"daily"`, `"weekly"` or `"monthly"`; the parameter also accepts null.